An organization that wants to give one workspace its own rate-limit values, or to remove values it set earlier, does both through the same Claude API call. The request is a `POST` to `/v1/organizations/workspaces/{workspace_id}/rate_limits/{rate_limit_id}`, and it affects the overrides of exactly one rate-limit group in that workspace. This operation belongs to the beta organization API and is named Set Workspace Rate Limits.